Rosa's house-painting crew writes hours on a paper sheet taped inside the van, and she snaps a photo of it every Friday. She has neither Gusto nor QuickBooks Payroll connected and figures Claude cannot help until she does.

It can. Without either connection, the payroll-prep skill in Anthropic's small-business plugin takes an uploaded spreadsheet or CSV, and it calls this a fully supported path. The skill notes that many small crews still run on a paper timesheet photographed at the end of the week, and that works too.

What Rosa receives is a validated run sheet, which lays out each person's hours by type and gross pay with any flags attached to the right name. She keys it into her own payroll provider. The skill counts that as a complete outcome rather than a partial one.